A useful renewal brief rests on the buyer's own spend numbers, says when to leave the table, and makes clear which requests to hold and which to trade. Legal should also be able to scan its table of contract changes quickly with nothing missed. Claude Academy's vendor negotiation prompt gets these results from Claude Cowork by drawing on the user's spend data, demanding a walk-away line, requesting three asks ranked by value, and spelling out the redline columns as clause, current, proposed, and our position.